WP Repo Standard is a plugin listed in the Claude marketplace for work on WordPress repositories. Its listing describes three jobs, each with its own command. `/wp-repo-standard:new` starts a WordPress plugin from wordpress-plugin-boilerplate. `/wp-repo-standard:adopt` takes an existing WordPress plugin or theme repo and brings it up to that boilerplate's standard. `/wp-repo-standard:submit` gets a plugin through WordPress.org review.